`zodOutputFormat()` and `jsonSchemaOutputFormat()` both supply a schema for structured outputs in the Claude TypeScript SDK, and they differ in response checking. `zodOutputFormat()` validates what comes back. `jsonSchemaOutputFormat()`, which takes a plain JSON schema, does not. Some constraints, `minimum` among them, are not supported by the Claude API, so with the plain-schema helper a violation of one of them goes uncaught.

```typescript
// A quantity below 1 in the response is not caught by this helper
jsonSchemaOutputFormat({
  type: "object",
  properties: { quantity: { type: "number", minimum: 1 } },
  required: ["quantity"],
  additionalProperties: false
} as const);
```